Pictures reach a school yearbook tool in two ways. Some are files that students drag in from their laptops, and others are links to the sports department's web gallery. The developer wants Claude Sonnet 5.6 (`claude-sonnet-5-6`) to draft captions for both kinds.

An image block in the Claude Messages API has a `source` object that says where the picture comes from, and it supports two types. A `base64` source suits the dragged-in files: it has `"type": "base64"`, a `media_type` such as `image/jpeg`, and the encoded `data`. A `url` source suits the gallery links, with just `"type": "url"` and the `url`.

```python
file_source = {"type": "base64", "media_type": "image/jpeg", "data": image_data}
link_source = {"type": "url", "url": gallery_link}

block = {"type": "image", "source": link_source}
```

Either source goes inside a block with `"type": "image"`, placed in a `user` message's `content` array.